Who decides how student work is supervised in a law school clinic that uses Anthropic's legal-clinic plugin (claude-for-legal repository)? The professor does, and the plugin's setup interview only asks for the chosen supervision style and writes it down. Bringing students up to speed also lies outside that interview, since onboarding belongs to the `/ramp` command. The interview itself, run once by the professor to set up the clinic, is the skill named cold-start-interview.